Compliance API activation is a side effect of accepting the terms for Enterprise Frontier Safeguards (EFS, beta) on Claude Platform. The API starts recording activity for the accepting organization and for every other eligible organization linked to its Verification Portal profile (portal.anthropic.com). Linking an organization to that profile after acceptance can bring it the Compliance API as well. In a Claude Console organization that has EFS, there is no way to turn the Compliance API off yourself.